Deploying and managing containers, provisioning infrastructure and triggering deployment pipelines are each assigned to a separate MCP server in one of Anthropic's example Claude Code plugins. Containers go to `kubernetes`, infrastructure to `terraform` and pipelines to `github-actions`; all three are configured under `mcpServers` in the plugin's `.mcp.json`. The agent that draws on this trio is deployment-orchestrator, defined in the sample `enterprise-devops` plugin.